**Q: I have several hundred documents to get through, and handing them all to a single agent feels like the wrong shape. Does Claude Managed Agents have something built for jobs this big?**

It does, and the feature is called dynamic workflows. With it, your agent can run many agents in phases, and the whole effort executes as a background workflow run. Jobs that span hundreds of documents or draw on many sources are the kind of work it suits.

You switch it on in the `multiagent` configuration of the agent, which is the saved object that holds the model, system prompt and tools:

```
multiagent: {type: "multiagent_20261001", workflows: {type: "enabled"}}
```

Add a line to the system prompt saying when the agent should start a run. The runs have their own events, named `workflow_run.*`.